To identify a member who was removed from an organization, read two fields in the Claude Compliance API activity feed. The member's tagged ID, in a form like "user_01HX...", is in `deleted_user_id`. The email address is in `deleted_user_email`, but only when it is known. These fields come with the activity type `org_user_deleted`, which can be listed on its own:

```
GET /v1/compliance/activities?activity_types[]=org_user_deleted
```